**How to manage federation issuers, rules and rule workspaces with the Anthropic Python SDK (beta)**

Federation in the beta organization API has three resources under `client.beta.organization.federation`: issuers, rules, and the workspaces attached to each rule.

1. Create an issuer with `issuers.create(**params)`, a POST to /v1/organizations/federation_issuers. Read it later with `retrieve(federation_issuer_id)` (GET) and change it with `update(federation_issuer_id, **params)` (POST). These calls return `BetaFederationIssuer`, and `list(**params)` (GET) returns the page object `SyncPageCursor[BetaFederationIssuer]`.
2. Create a rule with `rules.create(**params)`, a POST to /v1/organizations/federation_rules. The matching `retrieve(federation_rule_id)` (GET) and `update(federation_rule_id, **params)` (POST) return `BetaFederationRule`, as `create` does. `list(**params)` (GET) returns `SyncPageCursor[BetaFederationRule]`.
3. Attach a workspace with `rules.workspaces.add(federation_rule_id, **params)`, which posts to /v1/organizations/federation_rules/{federation_rule_id}/workspaces and returns `BetaFederationRuleWorkspace`. A GET on that path is made by `rules.workspaces.list(federation_rule_id, **params)`, returning `SyncPageCursor[BetaFederationRuleWorkspace]`.
4. Detach a workspace with `rules.workspaces.remove`. Its argument order differs from `add` and `list`: `workspace_id` comes first, and `federation_rule_id` must be passed by keyword. The call sends DELETE /v1/organizations/federation_rules/{federation_rule_id}/workspaces/{workspace_id} and returns `WorkspaceRemoveResponse`.

```python
def swap_workspace(client, federation_rule_id, old_workspace_id, **add_params):
    workspaces = client.beta.organization.federation.rules.workspaces
    added = workspaces.add(federation_rule_id, **add_params)
    removed = workspaces.remove(
        old_workspace_id, federation_rule_id=federation_rule_id
    )
    return added, removed, workspaces.list(federation_rule_id)
```